Validating, overseeing, and auditing are the human jobs in a sales funnel that humans don't run themselves. The agent doing the running sets its own process, since the team chose not to script every step. It adjusts itself toward goals such as qualified-opportunity conversion and velocity, with persistent memory preserving what it learns. This design belongs to the agentic go-to-market capability that Cox Communications and Accenture had in pilot, as Anthropic described it on June 29, 2026.